**Finding out whether a tool call was allowed, asked about or denied**

The permission outcome of a tool call in Claude Managed Agents takes one of three values, `allow`, `ask` or `deny`, and it appears in the `evaluated_permission` field of the event that reports the call. An `evaluation` field usually accompanies it. For a built-in tool (`agent_toolset_20260401`), the reporting event is `agent.tool_use`. For an MCP tool it is `agent.mcp_tool_use`. Output comes separately: look for `agent.tool_result` after a built-in call and `agent.mcp_tool_result` after an MCP call.